Before scheduling an hour of maintenance, Dwayne, an on-call engineer, wants to know what employees see if the service that hands out Claude Desktop settings returns errors. That service is a bootstrap server, the HTTPS endpoint that supplies each user's configuration, and the app reacts by status code. On `200` it parses the response and applies it. On `304` it re-serves the response it cached, having sent `If-None-Match`. A `3xx`, or any other non-2xx status apart from `401` and `403`, is a fetch error. In that case Claude Desktop falls back to the last good response from the current session, if there is one. Without such a response, the app stays in the degraded sign-in state. So people who already loaded settings this session keep them, while someone with no good response this session does not.